Checking that a screenshot capture pipeline and its coordinate scaling give the expected results is easier when each computer use tool can be run on its own. Anthropic's reference implementation for computer use with Claude provides a small web interface for that, covering screenshots, click-coordinate capture, typing, scrolling and zooming one at a time.

```
uvicorn debug.server:app --reload
```

Running this command opens the utility that Anthropic's May 13, 2026 guide names the tool debug panel.